Past sessions with Claude Fable 5 hold lessons that a newly created notes location, such as a Markdown file, does not yet contain. To move them over, ask the model to reflect on those earlier sessions, to have subagents pick out the core themes and lessons, and to save the results in a named location. The request should also tell the model to refer to that location in future work. Filling the store from existing history in this way is called bootstrapping the memory system.